The words in parentheses, "Google managed" or "Anthropic managed", settle which Python client to use for Claude Models on Google Cloud. For the Anthropic managed offering, run `pip install "anthropic[google_cloud]"` and supply a workspace ID through the `ANTHROPIC_GOOGLE_CLOUD_WORKSPACE_ID` environment variable or the `workspace_id` constructor argument. The class for it is the beta client `AnthropicGoogleCloud`. For the Google managed offering, run `pip install "anthropic[vertex]"` and use `AnthropicVertex`. The Anthropic Python SDK exports both names from one package:

```python
from anthropic import AnthropicGoogleCloud  # Anthropic managed, beta
from anthropic import AnthropicVertex  # Google managed
```